# Hash tiles and entry bundles

Anthropic's transparency log for Access Transparency events, a beta feature for eligible customers, follows the C2SP tlog-tiles format. That open specification serves a log as signed checkpoints plus static blocks of data, so that a client can do the cryptographic work on its own side. The Compliance API exposes two kinds of block, both returned as `application/octet-stream`.

A **hash tile** comes from `GET /v1/compliance/transparency_log/tile/{level}/{index}`. Its body is a run of 32-byte SHA-256 hashes placed end to end. These tiles are the raw material from which a tlog-tiles client computes proofs itself.

An **entry bundle** comes from `GET /v1/compliance/transparency_log/tile/entries/{index}`. It holds consecutive leaf entries, and a big-endian `uint16` in front of each entry gives that entry's length. Bundles are addressed, cached and served in partial form exactly as hash tiles are, and they produce the same errors.

The two differ in content. A bundle carries event plaintext, namely the canonical bytes of each Access Transparency event. For that reason every transparency log endpoint, including those that return only hashes, requires the same scope as the Activity Feed.

Caching depends on whether a block is complete. A full tile never changes, and its response says so with `Cache-Control: private, max-age=604800, immutable`. A partial tile is replaced as the tree grows, so it arrives with `Cache-Control: private, no-store`. A client that honors these headers reuses full tiles and bundles from its cache and fetches partial ones afresh.